**Lab exercise: three responses, three ways to read the body (Anthropic C# SDK)**

**Goal.** Practice the Anthropic C# SDK calls whose body you read in a second step. You need an `AnthropicClient` named `client`, message parameters named `parameters`, and the ID of a file to download from the Claude API.

**Step 1: a raw, non-streaming message.** `WithRawResponse` makes a call return HTTP details rather than a parsed class. Convert the result to a `Message` with `Deserialize()`.

```csharp
var raw = await client.WithRawResponse.Messages.Create(parameters);
Console.WriteLine(raw.StatusCode);
Message deserialized = await raw.Deserialize();
```

**Step 2: a raw, streaming message.** Switch to `CreateStreaming`. The parsing method changes to `Enumerate()`, and you consume its `IAsyncEnumerable` with `await foreach`.

```csharp
var rawStream = await client.WithRawResponse.Messages.CreateStreaming(parameters);
await foreach (var item in rawStream.Enumerate())
{
    Console.WriteLine(item);
}
```

**Step 3: a file.** `client.Files.Download` returns an `HttpResponse`, because it is a binary-response method for data that shouldn't necessarily be parsed. Open the body with `ReadAsStream()` and copy it out, with `using` on the response and on each stream. `FileDownloadParams` is in `Anthropic.Models.Files`.

```csharp
FileDownloadParams download = new() { FileID = "file_id" };
var path = "/home/user/documents/report.pdf";

using var response = await client.Files.Download(download);
using var contentStream = await response.ReadAsStream();
using var fileStream = File.Open(path, FileMode.Create);
await contentStream.CopyToAsync(fileStream);
```

**Extension.** Replace `fileStream` with a different destination. `CopyToAsync` accepts any .NET `Stream`, so the target doesn't have to be a file.